Parts 1 and 2 of Enterprise Frontier Safeguards (EFS) setup on Claude Platform on AWS, adding cloud resources and turning on EFS for a workspace, need eight IAM actions beyond the storage-setup ones. EFS is in beta. They fall into three groups:

- Console: `AssumeConsole`
- Workspaces: `CreateWorkspace`, `ListWorkspaces`, `GetWorkspace`, `UpdateWorkspace`
- Keys: `RegisterKey`, `ListKeys`, `GetKey`

A principal that attaches a customer-managed key also needs the KMS permissions for that key.